The rules assistant for a board game café began as plain Messages API calls that searched only publisher sites. Its owner now wants a second version on Claude Managed Agents with the same short list of sites, and wonders whether the new requests need anything that the old ones did not.

They need one beta header: `managed-agents-2026-04-01`. Web domain restrictions, the `allowed_domains` and `blocked_domains` lists that control which hosts `web_search` and `web_fetch` can reach, are in Beta on Managed Agents, and that header is required to use them there. No other beta header is listed as required for the feature.

The older Messages API version can stay as it is. The header is listed for Managed Agents only, and domain restrictions are Available in the Messages API. In the new version, the lists go on the `web_search` and `web_fetch` entries of the agent toolset.